**The parameter I'm setting is a documented one, but I want to give it a value of a different shape than the Anthropic Java SDK expects. Can I get around the typed builder method?**

For JSON body parameters and properties, you can. Hand the normal builder method a `JsonValue`, the SDK's general JSON type, holding the undocumented or unsupported value. As an illustration, `stopSequences` is documented as a list, and this request sends a string there:

```java
import com.anthropic.core.JsonValue;
import com.anthropic.models.messages.MessageCreateParams;
import com.anthropic.models.messages.Model;

MessageCreateParams params = MessageCreateParams.builder()
    .maxTokens(1024L)
    .addUserMessage("Hello, Claude")
    .model(Model.CLAUDE_OPUS_5_6)
    .stopSequences(JsonValue.from("STOP"))
    .build();
```

Three cases on a Messages request are excluded: `model`, `maxTokens`, and a non-null `thinking` value. Trying it on those makes `create()` and `createStreaming()` throw an `AnthropicInvalidDataException`.